**With adaptive thinking enabled, can I nudge Claude Opus 4.8 to skip thinking on easy questions, or is it all or nothing?**

You can steer it. After you enable it with `thinking: {type: "adaptive"}`, how often Claude Opus 4.8 decides to think responds to prompting. It may think more often than you want, which can happen with large or complex system prompts. Guidance like this reins it in:

```text
Thinking adds latency and should only be used when it will meaningfully improve answer quality — typically for problems that require multistep reasoning. When in doubt, respond directly.
```

Measure the effect on performance after you add it, as you would with any prompting change.